Reviewing tools one at a time can hide a problem in a Claude Haiku 5.5 request. Six optional parameters on a `strict: true` tool seems small, but four tools like that reach 24, the ceiling for parameters not listed in `required`. Three strict tools with eight each arrive at the same number. The reason is that on Claude 5.5 and earlier models, and on Claude Mythos Preview, the complexity limits of structured outputs apply to the combined total across every strict schema in a single request.